**Is Streamlit how a Claude support chatbot is meant to ship, given that Anthropic's own walkthrough uses it?**

No. Streamlit appears in Anthropic's customer support walkthrough so that you can test the bot through a chat window. The walkthrough's examples are Python functions called inside a Streamlit app, launched like this:

```bash
streamlit run app.py
```

Deploying Claude as a real-time support chatbot requires an API service. The suggested route has two steps: put a simple API wrapper around your code (Flask or FastAPI can make it an HTTP service, for example), then build a user-friendly web interface that customers use to talk to the Claude-powered agent.